Collectors send photos of stamps to an auction house, where a Java service has Claude look at each image, call a catalog lookup tool, and stream a lot description to the screen. For the big autumn sale, the developer wants the same thing done unattended for thousands of lots.

The Message Batches API, which processes Messages API requests asynchronously, can take most of this setup as it is. Vision, tools and caching work in batch requests, as do most other Messages API features.

What cannot come along is a short list. A batch request can't set `stream`, `speed`, `fallbacks` or `max_tokens: 0`, and that holds even where the Java SDK builder offers a method for the setting. Async tools are also excluded, which means the wait tool and `status` on a `tool_result`. The auction house keeps the photos and the lookup tool and drops streaming.